The Probe SDK preflight readiness gate, described in the Zoom plugin for Claude, is a check run before user join/start flows, and it has five steps:

1. Request media permissions and enumerate devices.
2. Run targeted diagnostics for the selected microphone, camera and speaker.
3. Run a comprehensive network probe and collect the final report.
4. Apply the readiness policy (`allow`, `warn`, `block`) and present next steps.
5. Launch the meeting or session only when the policy permits.